**"A Skill is just files, so it runs the same anywhere"**

*That's my working assumption after years of shipping scripts. Is there a catch with Claude's Agent Skills?*

There is. The runtime environment a Skill gets depends on the product surface where it is used:

| Surface | Network | Packages |
| --- | --- | --- |
| Claude API | None | Pre-installed only, no installs during execution |
| Claude Code | Full, like any program on the user's computer | Install locally; global installs are discouraged |

On claude.ai, network access can be full, partial or none, depending on user or admin settings.

A script that downloads data can succeed in Claude Code and have no way to connect on the Claude API. Plan each Skill to work within the constraints of the surface that will run it.